**Production Lens Audit: where do I start?**

Start with one real project of your own. The Production Lens Audit is an exercise in Claude Academy's AI Fluency for Creative Work course, and it opens with three moves. Choose the project, break it into its real stages, and name the Time, Effort and Resources that each stage costs. Those three are the course's production constraints, the baseline costs of making creative work. Record them for every stage instead of giving one total for the project, because the next part of the audit also works stage by stage. With the costs named, you then take one AI tool and map how it changes them.